**Timeline of a first session with the Agent Battle bot server**

Layer 1 of Agent Battle ("Claude Plays Minecraft"), a workshop in Anthropic's `anthropics/cwc-workshops` repository, pairs a vanilla Minecraft server with a mineflayer bot. The bot's two HTTP endpoints, `GET /state` and `POST /action`, are there for a Claude tool-use loop to drive, and the code is open-source so that people in the audience can join the same server during demos. A first session unfolds in this order.

1. **Installation.** Java 21 and the Node dependencies come first, through `sudo apt-get install -y openjdk-21-jre-headless && cd bot && npm install`.
2. **Server launch.** Running `./server.sh &` starts Minecraft. On the first run it has a jar of roughly 50 MB to download.
3. **Bot launch.** The command `node bot.js &` brings up the bot.
4. **A 30-second wait.** The acceptance test pauses with `sleep 30` so that the world can generate and the bot can spawn.
5. **First inventory check.** At this point the `inventory` field from `GET /state` should be `[]`.
6. **Mining.** A `mine_block` action with the arguments `{"name":"oak_log","max":3}` is posted, and the inventory is expected to show three `oak_log`.
7. **Crafting.** Next comes `craft_item` with `{"name":"oak_planks"}`, and the test succeeds when `oak_planks` is present in the inventory.
8. **Any later restart.** Should the Minecraft server restart, the bot reconnects automatically with a backoff of 3 seconds.